**One codebase, both Bedrock platforms. Which models keep between-call reasoning on either?**

Ten models have interleaved thinking (reasoning between tool calls) available in the Messages API on both Amazon Bedrock and Amazon Bedrock (bedrock-runtime):

* Claude Fable 5.1 and Claude Fable 5
* Claude Mythos 5.1
* Claude Opus 5.5, 5, 4.8 and 4.7
* Claude Sonnet 5.5 and Claude Sonnet 5
* Claude Haiku 5.5

Build on the Messages API, where the feature is on by default as part of adaptive thinking, because neither Bedrock platform lists Managed Agents for it. Claude Haiku 4.5 also appears on both, but only as a beta that needs the deprecated extended thinking.